Legal exposure, not style, is the stated reason that made-up prices, guarantees, discounts and credentials are kept out of ads written for a small business. Anything in those four categories has to come from the owner before it can appear in the copy. Anthropic's Small Business plugin places this rule in its ad-manager skill, which tells Claude never to invent such details.